The client-letter skill, part of the legal-clinic plugin in Anthropic's claude-for-legal GitHub repository, drafts routine correspondence for law school clinics from templates. One of its templates is called "Brief status update." It covers routine notes of the "we filed it" or "we're waiting" kind, which tell a client where a case stands in a line or two. Fuller status updates fall outside this template, and the skill sends them to a different command, `/status client`.